`processingStatus()` on a `MessageBatch` reports the state of a Claude Message Batch, a set of Messages API requests handled asynchronously. Called on the object that `client.messages().batches().cancel(...)` returns in the Claude Java SDK, it prints `canceling`. The method returns a class and not a Java enum, so any comparison against a status constant such as `MessageBatch.ProcessingStatus.ENDED` uses `equals`.

```java
MessageBatch canceled = client.messages().batches().cancel(batch.id());
System.out.println(canceled.processingStatus()); // canceling
```